While debugging a fact-checking plugin for a newsroom, a developer finds `thinking` blocks sitting in the middle of a single Claude API response, between two tool calls. Her renderer had assumed that reasoning comes only at the top.

This is interleaved thinking, which changes where thinking blocks appear in a tool loop. It covers both client tools and server tools. With server tools, which the plugin uses, one response can hold thinking blocks between its calls. The renderer should walk through the content blocks in order and handle a `thinking` block at any position.

Interleaved thinking isn't what makes multi-step tool use possible. On models that support thinking with tool use, such as Claude Opus 4.8, Claude can chain tool calls with or without it. Only the placement of the thinking blocks differs.